**Claude Agent SDK Hello World example: install and run (TypeScript)**

Hello World is a simple TypeScript example in the anthropics/claude-agent-sdk-demos repository that demonstrates how to create autonomous agents with the Claude Agent SDK. A single npm command installs its five dependencies: the SDK itself, `typescript`, `@types/node`, `tsx` and `zod`.

```bash
npm install @anthropic-ai/claude-agent-sdk typescript @types/node tsx zod
```

After the API key and working directory are set up, the example is started through `tsx`:

```bash
npx tsx hello-world.ts
```